**Should I fill in every option on `BetaLimitedNetworkParams` up front?**

My Managed Agents environment uses limited networking in C#. I was going to set allowed hosts, package managers and MCP servers right away so nothing gets blocked later. Good idea?

**Answer:** Hold off. `BetaLimitedNetworkParams` in the Anthropic C# SDK has `AllowedHosts`, `AllowPackageManagers` and `AllowMcpServers`, and each should be set only if the job needs it. For Managed Agents (beta), the starting point is the object with none of the three set:

```csharp
Config = new BetaCloudConfigParams { Networking = new BetaLimitedNetworkParams() },
```

That line goes inside `client.Beta.Environments.Create`. Decide per property: a job that needs package managers justifies `AllowPackageManagers`, and it gives you no reason to set `AllowMcpServers` or `AllowedHosts` as well.